Chat, email and cloud storage are the recommended first connections, with a wiki, project tracker and CRM to be added later as needed. This advice comes from the Claude marketplace listing for the Enterprise Search plugin, which ties result quality to the number of company tools connected as MCP sources: "The more MCP sources you connect, the more complete your results."